# Worked example: lazy authentication for an online store's MCP server

An online store offers an MCP server with two tools: one searches products, and the other lists a customer's orders. Some shoppers don't have an account yet, and the store wants them to be able to ask Claude about products anyway, much as anyone can browse a website and signs in only to see an account.

The setup for this is called lazy authentication, and its setting in the Claude app is **Sign in when needed**. People use the safe tools freely, and Claude asks them to sign in only when they reach a tool that requires it.

One conversation runs like this:

1. A customer asks about a product. Claude calls the search tool and answers, with no sign-in.
2. The customer asks about an order, so Claude calls the order-listing tool, which needs sign-in.
3. That request carries no access token, so the store's MCP server rejects it with a `401` error.
4. The Claude app displays a Connect button in the chat, and the customer signs in to the store.
5. Claude calls the order tool a second time, now with an access token.

The access token in the last step is a temporary secret that identifies this one customer. Claude obtains it once the customer has signed in through the store's identity provider, the service that manages user accounts.

Two conditions apply. Lazy authentication works only with OAuth, the standard in which each person signs in with their own account, so it isn't available with an API key. It also takes extra code, so choose it only if some of your users may lack an account.